**Our services call Claude with all sorts of effort and thinking settings, and I've lost track of who sends what. Do the OpenTelemetry spans record that?**

They do, on the `anthropic.messages.create` span that the Anthropic SDK and the Claude API emit for Messages requests. Three attributes cover it:

- `gen_ai.request.reasoning.level` (string) is the `effort` value inside the request's `output_config`.
- `anthropic.thinking.type` (string) is the request's `thinking.type`.
- `anthropic.thinking.budget_tokens` (integer) is the `budget_tokens` value in the request's `thinking` object.

All three reflect what the request set. If a request leaves one of these values out, the matching attribute is absent from the span; no default is filled in.